`/ip-legal:clearance` is the command that runs the trademark clearance first pass in the IP Counsel plugin of Anthropic's anthropics/claude-for-legal repository. It accepts a quoted description of the proposed mark, the goods or services, and the jurisdictions:

```
/ip-legal:clearance "APEXLEAF for an outdoor apparel line, planned launch US + EU"
```

It can also be run bare, and the skill then asks for the mark, goods, classes and jurisdictions:

```
/ip-legal:clearance
```